**Where do Claude Tag's handoffs and incident write-ups come from?**

They come out of the Slack thread. Claude Tag is Claude in Slack as a teammate, and the description of Anthropic's webinar "Claude Tag on-call: A new teammate in your incident channel" says that handoffs, incident summaries and postmortem drafts come out of the thread in which it works. How that happens was one of the webinar's listed learning points. The incident demo described for the session includes two related steps: Claude briefs a responder who joins late, and it has a postmortem draft waiting.